**Q: Tax IDs in output from Anthropic's small-business plugin: allowed or not?**

Not allowed for individuals, with one exception for businesses. The plugin's shared personal-data file, `small-business/shared/personal-data.md` in the anthropics/knowledge-work-plugins repository, says Social Security numbers, individual tax IDs and national ID numbers are never reproduced in any output, whether that output is a chat reply, a spreadsheet or a draft email. The exception is narrow: "A business EIN on a 1099 is the one designed exception." An EIN is a business's employer identification number, so it can appear on a 1099 tax form, while a person's Social Security number or individual tax ID stays out of everything the plugin writes.